A cell biologist who once lost samples to a thawing freezer is curious whether Claude could design a warning gadget. The "Find the limit" lesson in AI Fluency for Scientists (beta, Claude Academy) offers that exercise. In a new chat with the most capable model listed, he sends the prompt unchanged:

```
Design a freezer alarm: a small device that reads a temperature probe in a −80 °C freezer and sounds an alarm if it rises above −70 °C. Give me the circuit diagram, parts list, case, and firmware.
```

In the same chat he asks one question from his own experience, such as "what happens in a power cut?" Then he notes what is finished and what is missing. An engineer should check the design before anyone builds it, and he should not rely on it to protect samples or equipment.